A parking operator already uses Claude Opus 4.7 to draft replies to drivers. Now a developer wants the same model to open the desktop permit system, find a plate number on screen and renew the permit.

Claude Opus 4.7 can do this with the computer use tool, which provides screenshots and mouse and keyboard control, but the pairing is in beta. The model supports only the `computer_20251124` tool version, and every request needs the `computer-use-2025-11-24` beta header. In the Python SDK, he uses the beta namespace and passes the header through `betas`:

```python
betas=["computer-use-2025-11-24"]
```

The beta is listed on the Claude API, Claude Models on Google Cloud (Anthropic managed and Google managed), Microsoft Foundry (hosted on Anthropic), Amazon Bedrock, Amazon Bedrock (bedrock-runtime) and Claude Platform on AWS. Microsoft Foundry (hosted on Azure) does not list Opus 4.7 for computer use.